The StockPilot eval score is the single number that summarizes how an inventory agent did across the 12 eval tasks in Anthropic's StockPilot workshop from Code with Claude 2026. It is computed as:

```
Score = (PASS + ½·PASS-SLOW) / 12
```

Each PASS result counts as a full point. PASS-SLOW marks a task that passed slowly, and it counts as half a point. The total is divided by the number of tasks.